A hosted shopping agent built from `anthropics/commerce-agents` has one way to write memory and two ways to read it back. The write passes through validation and filtering, and its tool is `save_memory`. One read delivers the profile with memory facts injected alongside it, under the name `get_preferences`. The other read is `recall_memories`. All three tools are served by the repository's storefront-mcp-server.